**Token refresh in MCP's OAuth Client Credentials extension**

Token refresh is one of the requirements that the OAuth Client Credentials extension places on a Model Context Protocol (MCP) client. The client must implement logic that obtains a new access token before the current one expires. The reason is lifetime: tokens issued through the client credentials grant typically last for a shorter time than user-delegated tokens.